# How to install and update the claude-for-msft-365-install plugin

The claude-for-msft-365-install plugin, titled "Claude for Office — Direct Cloud Setup", lives in Anthropic's GitHub repository anthropics/financial-services. It is tooling for administrators. Its purpose is to configure the Claude Office add-in so that the add-in calls the organization's own cloud instead of Anthropic's API. That cloud can be Vertex AI, Bedrock, or an LLM gateway.

**Step 1: Add the marketplace and install the plugin.** Run these two commands in order:

```bash
claude plugin marketplace add anthropics/financial-services
claude plugin install claude-for-msft-365-install@claude-for-financial-services
```

**Step 2: Run the setup wizard.** Inside the session, enter `/claude-for-msft-365-install:setup`. This command is an interactive wizard with three jobs. It provisions cloud resources, it handles admin consent, and it writes the manifest, which is the customized XML file for the Claude Office add-in.

**Step 3: Pull newer versions when needed.** One command fetches the latest version of the plugin:

```bash
claude plugin update claude-for-msft-365-install@claude-for-financial-services
```

The update applies only once the session has been restarted, so restart before relying on the new version.

**Step 4: Decide whether to run setup again.** An update does not by itself call for another pass through the wizard. Re-run `/claude-for-msft-365-install:setup` only if you need to regenerate the manifest with new options. If the existing manifest still has the options you want, the update command and a restart are the whole procedure.